**Why Claude Code uses PowerShell instead of Bash on Windows**

On a native Windows machine, Claude Code may use PowerShell as the shell tool rather than the Bash tool. That happens when one recommended program is missing. A user who wants the Bash tool to be available should install Git for Windows, from https://git-scm.com/downloads/win. People running Claude Code under WSL can skip it, since their setup has no need for it.